**Passing the subscription and token to Zoom's WebSocket**

To open a Zoom event stream, a client supplies its subscription ID and its Server-to-Server OAuth access token. The quick start in the Zoom plugin's `setup-zoom-websockets` skill puts both into the query string of the connection address, as `subscriptionId` and `access_token`, and notes that the address is taken from the subscription settings. The resulting URL has this form:

```
wss://ws.zoom.us/ws?subscriptionId=${SUBSCRIPTION_ID}&access_token=${accessToken}
```